**Where `requests_per_minute` and `input_tokens_per_minute_cache_aware` appear**

The strings `requests_per_minute` and `input_tokens_per_minute_cache_aware` are examples of limiter types in the Claude API. A limiter type identifies which rate limit a configured number belongs to. Both strings are shown on the Rate Limits page of the beta organization reference, offered as samples rather than as the full set. The place they occupy is the string field `type` of the beta object `BetaOrganizationRateLimitValue`, next to the numeric field `value` that gives the configured limit.